An online catalog whose photos are already hosted on the web can show them to Claude without embedding any image bytes in a Messages API request. The image block simply states where the photo is, using the `url` source type. On Amazon Bedrock and Claude Models on Google Cloud (Google managed), the photo has to be sent as base64 instead. This Python SDK example asks `claude-opus-5-6` about a hosted JPEG:

```python
client = anthropic.Anthropic()
source = {
    "type": "url",
    "url": "https://platform.claude.com/docs/images/vision-example.jpg",
}
message = client.messages.create(
    model="claude-opus-5-6",
    max_tokens=1024,
    messages=[
        {
            "role": "user",
            "content": [
                {"type": "image", "source": source},
                {"type": "text", "text": "Write a caption for this photo."},
            ],
        }
    ],
)
print(message)
```